Something looks broken to Hannah, a backend developer. She wrote an approval function for her Claude agent and put a print statement at the top, yet files get edited and searches run without the line ever printing. Her options look like this:

```python
options = ClaudeAgentOptions(
    permission_mode="acceptEdits",
    allowed_tools=["Read", "Grep", "Glob"],
)
```

This is how the Python Agent SDK's `can_use_tool` callback works. The callback replaces the interactive permission prompt, so the SDK calls it only when the permission evaluation flow resolves to a prompt. A call that an `allowed_tools` entry or a settings allow rule approves runs without it. So does a call that the permission mode approves, such as a file edit in `acceptEdits` mode. Her searches are covered by `allowed_tools` and her edits by the mode. A `PreToolUse` hook runs for those calls too.